`onUserVideoStatusChanged` is where the Zoom plugin's Raw Video Capture example starts and stops capture for each user. The callback belongs to an `IZoomVideoSDKDelegate` in the Zoom Video SDK for Windows. For every user in `userList`, it reads the video status from the user's pipe, starts capture if video is on and the user has no entry in the `m_captures` map, and stops capture if video is off:

```cpp
ZoomVideoSDKVideoStatus status = user->GetVideoPipe()->getVideoStatus();

if (status.isOn) {
    if (m_captures.find(user) == m_captures.end()) {
        StartCapture(user);
    }
} else {
    StopCapture(user);
}
```